The timesheet intake reference of the payroll-prep skill, in Anthropic's Small Business plugin, states that period boundaries matter most at month end. Its example is a week that straddles the 31st: for job costing, that week has hours in two months, but it produces only one paycheck. The skill's instruction to Claude is to keep the pay period whole and let the books sync handle the split between months.